Mei's plugin tests pass on a teammate's computer. On her native Windows PC, every case shows a run error and a score of 0 as soon as the command grants shell access.

The cause is a missing sandbox backend. If Bash or PowerShell is granted to `claude plugin eval` (Claude Code v2.1.269 or later) on a machine that can't confine the commands, Claude Code refuses each run and does not fall back to running it unconfined. The case then reports a run error and usually scores 0.

Native Windows has no backend, so Mei should run suites that grant a shell under WSL2. On Linux, the packages `bubblewrap` and `socat` must be installed first, which matters to her again when she sets up the team's Linux CI machine.